**Decision guide: picking a platform for an agent that needs memory stores**

Memory stores give a Claude Managed Agents agent persistent memory that outlasts a single session. You can use them, in beta, through the Managed Agents API on the Claude API, Amazon Bedrock, Claude Platform on AWS, or Claude Models on Google Cloud (Anthropic managed). Availability is broad, but the platforms do not behave identically. Three questions help with the choice.

**Will your sessions run on self-hosted environments?** Two platforms rule out that combination. With Claude Platform on AWS, a session on a self-hosted environment cannot attach a memory store. With Claude Models on Google Cloud (Anthropic managed), memory stores are unsupported for sessions on self-hosted environments. If your design on either platform needs both self-hosting and cross-session memory, one of the two requirements has to change, or the platform does.

**Does your design assume the store appears as a directory?** On Amazon Bedrock it does not. The agent there works with a store through memory tools that the service itself runs, instead of through a directory mounted in the sandbox. Instructions written around a mounted path do not describe how a Bedrock agent reaches its memory. To configure it, follow AWS's documentation.

**Does the model choice change the release status?** It does not. Memory stores are in beta on every supported model, so moving from `claude-sonnet-4-6` to `claude-opus-5-6`, for instance, leaves you on a beta feature either way.